**Why a Claude Code status line may show no usage figures**

A custom status line in Claude Code that is meant to display rate limit usage can find nothing to read in its stdin JSON. Before the first API response, that is expected for everyone. It is also expected for anyone who is neither a claude.ai Pro, Max, or Ultra subscriber nor behind a Claude apps gateway with spend limits. In those cases the `rate_limits` object is simply missing, so write the script to cope with absent fields, for instance by printing only the model name.